**Removing old action instances in the email-agent demo**

Action instances that the agent creates in the email-agent demo (anthropics/claude-agent-sdk-demos, Actions Specification v2) can be cleared from memory once they pass a certain age, measured from their `createdAt` value. Without an argument the cutoff is one hour (3600000 milliseconds), and a different limit can be passed in milliseconds. After removal, trying to run such an instance through `executeAction()` gives the message "Action instance not found". This cleanup is optional, and the TypeScript method that performs it is `ActionsManager.pruneInstances(maxAge)`.